**Steps to archive a Claude project**

Archiving a project in Claude takes three steps:

1. Navigate to the project to be archived.
2. Click the three dots ("..." button) in the upper right corner.
3. Confirm that the project should be archived.

Archiving declutters the project list but doesn't remove members or reset sharing permissions. An archived project cannot be deleted until it is unarchived.